**Can an application on a 4.x Claude model get JSON that fits a schema?**

Yes, on six model IDs from the 4.x generation: `claude-opus-4-8`, `claude-opus-4-7`, `claude-opus-4-6`, `claude-opus-4-5-20251101`, `claude-sonnet-4-6` and `claude-haiku-4-5-20251001`.

Fourteen other IDs offer the same capability. Opus has `claude-opus-5-6`, `claude-opus-5-5` and `claude-opus-5`. Sonnet has `claude-sonnet-5-6`, `claude-sonnet-5-5` and `claude-sonnet-5`, and Haiku has `claude-haiku-5-5`. Fable covers `claude-fable-5-2`, `claude-fable-5-1` and `claude-fable-5`, while Mythos covers `claude-mythos-5-2`, `claude-mythos-5-1`, `claude-mythos-5` and `claude-mythos-preview`.

On all twenty models, the stable Claude Platform feature that supplies schema-shaped JSON is called structured outputs.